**Output styles and the append-system-prompt flag compared**

Claude Code has two ways to place instructions in the system prompt. Anthropic's article "Steering Claude Code" (June 18, 2026) described both.

**Where the instructions live.** Output styles are files in `.claude/output-styles/`, and they load at the start of every session. The `append-system-prompt` flag is passed at invocation time and applies only to that invocation.

**What happens to the defaults.** A custom output style replaces the default one unless its frontmatter sets `keep-coding-instructions: true`. Without that setting, Claude Code loses its software-engineering instructions on how to scope changes, when to add or omit code comments, what to do about security concerns, and verification habits such as running tests before declaring work complete. It becomes more of a general assistant. The flag is only additive: the original system prompt stays, and Claude's role is not modified.

**Caching and tokens.** Output styles are never compacted and are cached after the first request in a session. Appended text increases input tokens, although prompt caching reduces that cost after the session's first request. Asking for a more verbose or longer style raises output tokens too.

**Adherence.** Anthropic says that output styles, because they sit in the system prompt, carry more instruction-following weight than CLAUDE.md, rules, skills, subagents or hooks, and that they should be used judiciously. For appending, it warns of diminishing returns: generally, the more instructions are added this way, the less strictly Claude follows them, particularly if any contradict.

**Best fit for the flag.** Anthropic recommends it for specific coding standards, output formatting or domain-specific knowledge.